For a sports statistics site, a developer returns match data to an agent and attaches a new instruction at the same moment: "From now on, write summaries for a youth audience." The plan assumes a fixed order, in which the agent first reads what its script produced under the old instructions and only then switches style. In testing, the new style showed up one step early.

That order isn't guaranteed in Claude Managed Agents when a session uses async tools, a beta feature enabled with the header `managed-agents-2026-04-01`. A `system.message` sent together with a call's result can take effect before the agent reads the output of the script. The developer should word the `system.message` so that it still makes sense if it already applies when the agent looks at that output.